# Questions and Answers: Dynamic Subtasks or Fixed Ones?

These answers draw on the Claude Cookbook's Python recipe "Orchestrator workers", published December 19, 2024.

**What does the orchestrator-workers pattern do that a fixed workflow does not?**

It lets a central LLM, the orchestrator, look at each input and decide how to divide the work before worker LLMs carry out the pieces. The task breakdown therefore changes with the specific input, while a fixed workflow produces the same variations regardless of context.

**What did that look like in practice?**

The recipe's example asked for a product description and returned multiple marketing copy variations for a water bottle. Each was tailored to a different audience and context. The developer never pre-defined what those variations should be.

**My application always needs the same three versions of every text. Should I add an orchestrator?**

No. When subtasks are always the same, use pre-defined parallelization, where you fix the subtasks in advance. The orchestrator's purpose is choosing subtasks, and in your case the choice is already made.

**I need one short tagline per product. Would several workers help?**

The recipe advises against the pattern for simple tasks with a single, clear output. The added complexity isn't justified there.

**Response time is critical in my application. Is the pattern still an option?**

Latency-critical applications are on the recipe's list of cases to avoid, because multiple API calls add overhead.

**So when is it worth the extra machinery?**

It fits complex tasks where you cannot predict the needed subtasks in advance and the best ones depend on the input.